Saved links to the Claude Console survived its move on January 12, 2026, because Anthropic put an automatic redirect in place. Someone who typed or clicked the previous address, `console.anthropic.com`, was sent on to the new location. The change was part of the Claude brand consolidation, and it placed the Console at `platform.claude.com`.